Hannah does QA on a small team experimenting with the archived riv2025-long-horizon-coding-agent-demo repository from Anthropic. The backend of their generated app is deployed, and she asks two things: when will the screens start talking to the real server, and when do tests get written?

Both answers are in the last two lines of the agent build order in `prompts/BUILD_PLAN_TEMPLATE.md`:

```
Phase 3: Wire VITE_API_URL into frontend, connect to live API
Phase 4: Polish UI, write tests, final commit
```

Phase 3 follows the backend work of Phases 2a and 2b. The agent wires `VITE_API_URL` into the frontend, which connects it to the live API. Phase 4 is the closing phase and has three parts: polishing the UI, writing tests and making the final commit. Hannah can expect the live connection before the tests, and she can describe her testing strategy in the plan's `<key_implementation_notes>`.